**If I already have a plugin marketplace's ID, I can fetch just that one from the Claude API, correct?**

Correct. The Get Plugin Marketplace endpoint, part of the Claude API's beta organization endpoints, retrieves a single plugin marketplace by its ID. The ID goes in the path in place of `{marketplace_id}`:

```
GET /v1/organizations/plugin_marketplaces/{marketplace_id}
```

Pay attention to the HTTP method, because the same path serves a second operation. With `GET` it retrieves the marketplace, while `POST` is the Update Plugin Marketplace call, which sets a default installation setting. Without an ID in the path, `GET /v1/organizations/plugin_marketplaces` lists marketplaces instead of returning one.